**After creating an env var credential in Python, how do I confirm it came out header-only?**

Read it from the create response, which always returns both `injection_location` fields with their resolved values. This example uses the Python SDK for Claude Managed Agents (beta), with `vault` as an existing vault:

```python
env_credential = client.beta.vaults.credentials.create(
    vault_id=vault.id,
    display_name="Notion key",
    auth={
        "type": "environment_variable",
        "secret_name": "NOTION_API_KEY",
        "secret_value": "ntn_your-secret-here",
        "networking": {"type": "limited", "allowed_hosts": ["api.notion.com"]},
        "injection_location": {"header": True},
    },
)
if env_credential.auth.type == "environment_variable":
    location = env_credential.auth.injection_location
    print(location.header, location.body)  # True False
```

Check `auth.type` first, then inspect `header` and `body`. You sent only `header`, so `body` resolves to `False`, and the secret is substituted into request header values alone. The `secret_value` is write-only and never appears in a response.